# Admin briefing: from label table to add-in manifest

This briefing is for an administrator using the claude-for-msft-365-install plugin to restrict the Claude for Office add-in by document. The setting involved is `access_policies`, which holds allow and deny statements.

**What can be controlled.** The broadest control is the `addin.access` action, a kill switch that determines whether the add-in runs on the open document. It is keyed off that document's Microsoft Purview sensitivity label or its path. Narrower rules are possible, because any other feature can be scoped to the open document in the same way. A `deny` of that kind keeps the feature off for as long as a matching document is open.

**What to bring.** Label-based rules need the tenant's label taxonomy, pulled once with the Purview compliance PowerShell module. After a one-time `Install-Module ExchangeOnlineManagement`, run the following with your own admin account:

```powershell
Connect-IPPSSession -UserPrincipalName admin@theirtenant.com
Get-Label | Sort-Object Priority | Format-Table Priority, DisplayName, Name, Guid, ParentId
```

Sign-in is Microsoft's first-party flow, and no app registration is required. In the resulting table, the `Guid` column holds what statements match, and any row with a value in `ParentId` is a sublabel.

**What gets produced.** All statements go into one JSON array. A statement can cover more than one action by giving `action` an array:

```json
[
  { "effect": "deny", "action": ["file.upload", "skills.authoring"] }
]
```

**Where it goes.** The finished JSON is supplied as one more key to `/claude-for-msft-365-install:manifest`, the command that generates the customized add-in manifest XML.